# Choosing User-Level or Admin Scopes for a Zoom Integration: A Decision Guide

The partner-built `zoom-plugin` in the anthropics/knowledge-work-plugins GitHub repository includes an authorization-patterns reference that lists the OAuth scope each Zoom operation needs. A scope is a named permission attached to an access token. The reference gives two kinds: user-level OAuth scopes, and admin scopes, which end in `:admin` and which it associates with Server-to-Server (S2S) OAuth.

**Is the operation one that has both a user scope and an admin scope?** Operations on the caller's own resources do, and so does managing phone settings:

- Getting your own user info takes `user:read` or `user:read:admin`.
- Getting your own meetings takes `meeting:read` or `meeting:read:admin`.
- Creating a meeting for yourself takes `meeting:write` or `meeting:write:admin`.
- Listing your own recordings takes `recording:read` or `recording:read:admin`.
- Deleting your own recording takes `recording:write` or `recording:write:admin`.
- Accessing your own phone takes `phone:read` or `phone:read:admin`.
- Managing phone settings takes `phone:write` or `phone:write:admin`.

**Does the operation reach other users?** The reference marks the user scope for these operations "N/A", meaning that they require admin-level scopes and cannot be done with user-level OAuth:

- Listing all users requires `user:read:admin`.
- Creating a user requires `user:write:admin`.
- Getting any user's meetings requires `meeting:read:admin`.
- Creating a meeting for others requires `meeting:write:admin`.
- Listing any user's recordings requires `recording:read:admin`.
- Deleting any recording requires `recording:write:admin`.
- Accessing any user's phone requires `phone:read:admin`.

An app that only schedules meetings for the signed-in person and lists that person's recordings can therefore work with `meeting:write` and `recording:read`. Once the same app schedules meetings on behalf of other people, it needs `meeting:write:admin`, because no user-level scope covers that operation.